Every time Darnell asks a model for an explanation plus a plotting script, he cuts the script out of the reply by hand. He builds dashboards for a small retailer and wants his program to do the cutting.

The Claude Cookbook recipe "Using Haiku as a sub-agent" (published March 13, 2024) handles this in the prompt. One request asks Claude Opus 5.5 to answer the question and to generate Python matplotlib code, with the instruction "Enclose the code within `<code>` tags." The tags give the program fixed markers to search for in the reply text:

```python
start_tag = "<code>"
end_tag = "</code>"
start_index = response.find(start_tag)
end_index = response.find(end_tag)
if start_index != -1 and end_index != -1:
    code = response[start_index + len(start_tag) : end_index].strip()
    non_code_response = response[:start_index].strip()
```

The recipe runs the extracted code with `exec` only for the demo. It warns that in production, model-written code should be executed in a sandboxed environment.